**Q: Checking my understanding of Zoom RTMS: it's my client that tells the server it's ready for media, and also my client that picks which events it wants. Correct?**

Correct on both points. According to the RTMS reference in the partner-built Zoom plugin for Claude, the client sends message type 7, `CLIENT_READY_ACK`, to signal that it is ready to receive media. It sends type 5, `EVENT_SUBSCRIPTION`, to subscribe to events, and the same type handles unsubscribing.

The notifications themselves travel the other way. The server sends each one to the client as type 6, `EVENT_UPDATE`. All three values belong to `RTMS_MESSAGE_TYPE`, the enum that identifies the kind of each RTMS message: 5 and 7 go from client to server, and 6 goes from server to client.